# Questions from an Authorization Server operator about MCP refresh tokens

The answers below draw on SEP-2207 of the Model Context Protocol (MCP), created 2026-02-04. It has Final status and is a historical record; the current MCP specification is authoritative.

**Does SEP-2207 tell my server when to issue a refresh token?**
Providing guidance for Authorization Servers was one of the alternatives its authors rejected. Such guidance can vary, so the SEP relies on the OAuth and OpenID Connect (OIDC) specs for it. It does discuss the security reasoning, which the remaining answers cover.

**What is the harm in issuing one to a client that lacks the `refresh_token` grant?**
Your server wastes resources tracking tokens that nobody will use, and those tokens may pose security risks if they are leaked. Declining to issue them to clients that don't advertise support reduces the risk of long-lived tokens sitting in insecure storage, which the SEP counts as a security benefit.

**If a client does declare the grant, can I trust that?**
Not necessarily. Client metadata is self-reported. A malicious actor could register a client that claims `refresh_token` grant support precisely to obtain long-lived tokens.

**What can I do beyond reading the metadata?**
An Authorization Server MAY use a risk-based assessment step to apply additional restrictions instead of relying solely on the client's claims. The examples given are domain allowlists, reputation checks and verification requirements.

**Why is that step optional and open-ended?**
The SEP presents it as defense in depth: the step gives Authorization Servers flexibility to implement additional security controls.